**Q: My MCP server looks fine when I load test it at 20 concurrent calls, but that doesn't tell me where it starts to struggle. Do I have to launch a dozen separate runs?**

No. The MCP Inspector supports stepped and ramped load, which runs consecutive stages at rising load levels within a single run. One concurrency or rate only shows how the server behaves at that one level. A stepped run gives you one summary row per stage, so you can read down the rows and see where latency or errors begin to climb.

In the Inspector CLI, add `--load-steps` or `--load-ramp` to a `--load` run. In the web client, open the **Load test** panel on a tool and enter comma-separated **Steps**, by concurrency or by rate.